**Over a date range, is `distinct_user_count` just the daily user counts added together? And why is my conversation count sometimes null?**

It is not a sum. When you call the Claude API's Get Chat Project Usage endpoint (`GET /v1/organizations/analytics/apps/chat/projects`, Claude Enterprise plan, `read:analytics` key) in date-range mode with `starting_date`, `distinct_user_count` is recomputed as an exact distinct count over the whole window. A person who used a project on five different days in the range counts once.

`distinct_conversation_count` behaves differently. It is null on aggregated rows where a distinct count cannot be computed, so a null there means the figure is unavailable, not that the project had zero conversations.